Reading through a month of chat transcripts, the founder of a children's bookshop chain notices that one agent sounds like a bank, another is full of slang, and a third answers in four words. The printed style sheet taped beside each monitor has not changed much.

Wanting a consistent brand voice is a recognized indicator for using Claude in customer support. Human agents might vary in their communication styles, whereas Claude can be instructed to represent a brand's tone and values consistently. A developer building the shop's chatbot on Claude Platform describes that tone and those values in the instructions given to Claude. Beforehand, it can be useful to write out the actual words of an ideal customer conversation, since doing so gives a sense of the tone, response length and level of detail wanted from Claude.